A storage destination delete in Enterprise Frontier Safeguards (EFS, in beta) on Claude Platform ends Anthropic's use of a customer-owned Amazon S3 bucket but removes nothing from it. Transcripts, Safety Cases and your team's responses can still be in the bucket, and anyone who has access to the bucket and its key can read them. Before anyone uses that bucket for customer-owned storage again, empty it, earlier file versions included.